# Code review: the top of a STDIO weather server (Python MCP SDK 2.4.0 or higher)

The submitted `weather.py` starts a Model Context Protocol (MCP) server that will run over STDIO (standard input and output):

```python
from mcp.server import MCPServer
from pydantic import BaseModel

mcp = MCPServer("weather", version="1.0.0")
print("Processing request")

class Alert(BaseModel):
    event: str
```

**Blocking: remove `print()`.** It writes to stdout by default, and a STDIO server that writes there corrupts its JSON-RPC messages and breaks. Please switch to the standard `logging` module, which uses stderr, with one logger for this module that the tools can call.

**Add `subscriptions=False`.** This server never sends list-change notifications, so it should not claim that it does. The argument stops `MCPServer` from making that claim.

**Describe the model fields.** Defining tool return data as a pydantic `BaseModel` is the right approach, but `event` has no explanation. Give each field a `Field(description=...)`, and the class a docstring.

**Imports for the next step.** `MCPServer` correctly comes from `mcp.server`. For the tools, note that `ToolError` lives in `mcp.server.mcpserver.exceptions`, while `CallToolResult`, `TextContent` and `ToolAnnotations` are in `mcp.types`.

Suggested revision:

```python
import logging

from mcp.server import MCPServer
from mcp.server.mcpserver.exceptions import ToolError
from mcp.types import CallToolResult, TextContent, ToolAnnotations
from pydantic import BaseModel, Field

logger = logging.getLogger(__name__)

mcp = MCPServer("weather", version="1.0.0", subscriptions=False)

logger.info("Processing request")


class Alert(BaseModel):
    """One active weather alert."""

    event: str = Field(description="The kind of weather event")
```